Every shell command in an Auto mode task being refused, with nobody asked to approve, is expected behavior in Claude Desktop 19.9903.1 or later on an LLM gateway under two conditions: Claude Code's built-in safety check has ended for all organizations, and the session would have fallen back to it from the model provider's review. Scheduled tasks in either tab likewise have actions needing review refused without an approval request. Repeated attempts by Claude at such actions end the turn of a task or the run of a scheduled task.